Tool settings for computer use and for the advisor tool both need an update when this Python change is made:

```python
model = "claude-mythos-5-1"  # Before
model = "claude-mythos-5-2"  # After
```

Claude Mythos 5.2 returns a 400 error for `computer_20251124` everywhere except Amazon Bedrock. Declare `computer_toolset_20260801` in its place and update the agent loop for the toolset. With the advisor tool, which is in beta, a Claude Mythos 5.2 executor needs the advisor's `model` set to `claude-mythos-5-2` or `claude-fable-5-2`.